The `enum` keyword lists the permitted values of a parameter in a Claude API tool's `input_schema`, the JSON Schema that describes the tool's inputs. It is the recommended declaration for any parameter with a fixed set of values. The `unit` property of a `get_weather` tool uses it to offer two temperature scales:

```json
"unit": {
  "type": "string",
  "enum": ["celsius", "fahrenheit"],
  "description": "Temperature unit"
}
```

The property keeps its `type` and its `description` alongside the list of values.